A market-research agent combines web search with a custom spreadsheet tool, using a hand-written loop on the Claude Messages API. Sometimes it quits halfway through a report. The loop continues only when Claude asks for a custom tool and treats every other response as finished.

The field to check is `stop_reason`, which says why a response ended. A manual agentic loop continues while it is `tool_use` or `pause_turn`. The second value appears when the API's loop for server-side tools such as web search reaches its iteration limit, which explains the early exits. If you set `pause_after_compaction`, the loop also continues on `compaction`.

Continuing and running tools are separate decisions. Execute the spreadsheet tool only when `stop_reason` is `tool_use`. On `pause_turn`, append the response unchanged as an assistant message and send another request, with a cap on the number of resumes.